**`ANTHROPIC_AUTH_TOKEN` in Claude Code**

`ANTHROPIC_AUTH_TOKEN` is a Claude Code environment variable that supplies a custom value for the `Authorization` header. Whatever you set is prefixed with `Bearer ` automatically, so the variable should contain the token itself. In the example below, where `my-token` is a placeholder, the resulting header is `Authorization: Bearer my-token`.

```bash
export ANTHROPIC_AUTH_TOKEN="my-token"
claude
```